**`tool_choice` can change on every request**

`tool_choice` affects only the messages tier of the Claude API prompt cache. The cache has three tiers, tools, system and messages, and a different `tool_choice` leaves the first two valid, so the parameter can vary per request without losing cached tool definitions or the cached system prompt. The messages cache is still invalidated. Image changes and message-content changes fall in the same category. Editing the tool definitions themselves is different, since that invalidates all three tiers.